**Every place a retired model can block session creation?**

*I'm writing an audit script ahead of a retirement. I only check each agent's main model right now. What am I missing?*

Two more cases. In Claude Managed Agents (beta), creating a session returns a 400 error when the agent version has the retired model as its own model, when it has the retired model as its advisor model (the second model that the agent consults), or when the agent lists another agent that uses it.

For the first two, update the agent, resend the model settings you want to keep, and pin the new version if you pin versions. The listed-agent case has an order: update the listed agent first, then update the agent that lists it so that its list references the new version.